The built-in browser in Claude Cowork, a browser inside the Claude Desktop app, is controlled from Organization settings > Capabilities (claude.ai/admin-settings/capabilities). On Team and Enterprise plans it is on by default unless turned off, except in organizations that have enabled HIPAA. While it is off, users can't open the built-in browser and Claude can't use it.